**Isn't asking Claude to find something in a Word document just a keyword search with extra steps?**

It goes further than keyword search. Claude for Word, the Word add-in for Pro, Max, Team, and Enterprise plans, includes semantic navigation, which finds every provision or passage that touches a theme you name. Claude returns thematic matches, not just keyword hits, so a passage can turn up because of what it's about even when you haven't guessed its wording.

Ask "Find every provision touching data retention" or "Where does this agreement address termination?" and Claude comes back with results from across the document. Clicking a result navigates to the relevant location.